# Anthropic Support and claude.ai lockouts after an IdP change

Anthropic Support is the contact when nobody can sign in to claude.ai after a change to the identity provider (IdP). The message should come from the email address of an Owner or the Primary Owner of the Claude Enterprise organization. This applies to organizations moving from Claude Enterprise to Claude Desktop on 3P, the desktop app on a third-party inference provider.